### Confirming that trust is what blanks the status line

To find out whether a blank Claude Code status line is caused by missing workspace trust, look for the log entry `Status line command skipped: workspace trust not accepted`. It means Claude Code did not run the configured `statusLine` shell command because the trust dialog is still unaccepted. The cure has two steps, a restart of Claude Code followed by accepting that dialog. The entry is written when Claude Code is launched with the debug flag:

```bash
claude --debug
```